Olu, an infrastructure engineer, keeps seeing permissions opened to everyone during coding sessions. He wants a message to appear when that happens and needs to know the order of steps.

The writing-hookify-rules skill of the hookify plugin (anthropics/claude-plugins-official) sets out six steps for creating a rule, a markdown file that pairs a pattern with a message:

1. Identify the unwanted behavior.
2. Determine which tool is involved (Bash, Edit, etc.).
3. Choose the event type (bash, file, stop, etc.).
4. Write the regex pattern.
5. Create `.claude/hookify.{name}.local.md` in the project root.
6. Test immediately.

In Olu's case the tool is Bash, the event is `bash`, and the pattern is `chmod\s+777`. He can test as soon as the file is saved, because rules are read dynamically on the next tool use.